`https://accounts.google.com` is the issuer of the identity tokens that Google Cloud workloads get from the instance metadata server. In Workload Identity Federation (WIF), where a workload exchanges such a token for a Claude API access token, Anthropic validates tokens from this issuer directly through standard OpenID Connect (OIDC) discovery. No extra Google Cloud configuration is required for that validation to work.